Token counts reached the tables of the Claude for Government tenant portal's Analytics page in release 2026.12.11.1, as columns titled **Input tokens** and **Output tokens**. Administrators also began seeing exactly which lines and words an edit alters, both during editing and in **Preview impact**. That change view was for **Organization instructions**, found on the **Config** page.